**Questions from screen reader users about Claude Slides**

*Where do I get an overview of a deck?* Use the list of thumbnails, reached by pressing F6 until focus lands there. The "Canvas" view displays all slides together but offers a screen reader nothing to read.

*What works in the thumbnail list?* The Left and Right arrows step through slides, and the editor shows each one. Home goes to the first slide, End to the last, and Return (Enter on Windows) puts you on that slide. Delete or Backspace deletes the slide immediately, although a deck keeps at least one. Cmd+Z (Ctrl+Z on Windows) brings a deleted slide back.

*Can I change slides without the thumbnails?* Yes, provided nothing on the slide is selected. Page Up or the Left arrow goes back, Page Down or the Right arrow goes forward, and you hear the new slide's number and title. With an object selected, the arrows move that object instead, so press Escape first.

*Why does Tab pass over a slide's contents?* The slide is a single Tab stop. Press Return to go inside, where Tab and Shift+Tab visit each object and Tab doesn't leave the slide. Home and End reach the first and last object. Return on a group enters it, Shift+Return (Shift+Enter on Windows) goes up a level, and Escape goes back out to the slide. The slide and each object announce which key goes in and which comes back.

*Is there a known VoiceOver problem?* In Claude Desktop and in Chrome 150 to 152, VoiceOver doesn't read text in a slide's text box as you type or move through it. Chrome 153 or later avoids this.